An esports recap bot searches the web for match after match, and yesterday's results clog the conversation long after Claude has summarized them. Its maintainer has ten minutes before a tournament starts and no appetite for tuning thresholds.

Tool result clearing on the Claude API fits, since it removes the oldest tool results as context grows and leaves placeholder text in their place. It belongs to context editing, which is in beta. The smallest Python setup names the beta and the strategy type:

```python
response = client.beta.messages.create(
    model="claude-opus-5-6",
    max_tokens=4096,
    messages=[{"role": "user", "content": "Recap today's semifinal matches"}],
    tools=[{"type": "web_search_20250305", "name": "web_search"}],
    betas=["context-management-2025-06-27"],
    context_management={"edits": [{"type": "clear_tool_uses_20250919"}]},
)
```

Because the edit holds only `type`, every other option takes its default. Clearing starts once the prompt exceeds 100,000 input tokens, and the 3 most recent tool uses are kept. Each clearing invalidates cached prompt prefixes.